A math-homework helper stores Claude's replies complete with thinking blocks. When the older conversation is summarized, the developer is tempted to tidy the recent replies too, stripping the thinking and saving only the text.

Keep-tail compaction calls for leaving them alone. This Claude Platform beta (header `compact-2026-09-04`, select models such as Claude Opus 5.6) summarizes older turns and sends the most recent ones after the summary. Those kept turns are sent exactly as they are in the history, thinking blocks included.

In Python, that means storing each reply's full `content` and passing the kept slice through untouched. Below, `split` is the cut point and `summary` is the response to the compaction request made with `older`:

```python
history.append({"role": "assistant", "content": response.content})

older, recent = history[:split], history[split:]
# after a compaction request on older succeeds:
history = [{"role": "assistant", "content": summary.content}, *recent]
```